**Q: How are reading and managing events split across Zoom Events scopes?**

The split runs through the `zoom_events_basic` family of classic OAuth scopes, as recorded in the Zoom plugin for Claude in anthropics/knowledge-work-plugins from Zoom's developer docs. For reading, `zoom_events_basic:read` (view your Zoom events) and `zoom_events_basic:read:admin` (view all events information) both cover List events and Get an event. For changes, `zoom_events_basic:write` (manage your Zoom events) and `zoom_events_basic:write:admin` (view and manage events information) both cover Create an event, Update an event, Delete an event and Event actions. The listing and retrieval APIs appear under the read scopes, and the four modifying APIs appear under the write scopes.